With the deadline close, a junior analyst asked his team lead which exhibits in the financial part of a first-coverage report could not be dropped under any circumstances. The initiating-coverage report template in Anthropic's `anthropics/financial-services` repository gives a direct answer. It marks the Financials section, pages 21-24, as a "CRITICAL SECTION" and tags two of its charts "MUST HAVE". The first is revenue by product or segment, drawn as a stacked area chart. The second is revenue by geography, drawn as a stacked bar chart. The template's usage notes single out the same two breakdowns for specific emphasis across the whole report. The lead told the analyst to build those two first, using exactly those chart types, before turning to the remaining financial exhibits.